**Pointing PHP code at `bedrock-mantle` in a chosen AWS Region**

A developer who has settled on `bedrock-mantle` for Claude on Amazon Bedrock needs two things in PHP: the right class and an AWS Region. The Anthropic PHP SDK takes the Region as a named constructor parameter, `awsRegion`, and the class that accepts it is `Anthropic\Bedrock\MantleClient`. In the line below, `$awsRegion` is a variable that the application has already set.

```php
$mantle = new \Anthropic\Bedrock\MantleClient(awsRegion: $awsRegion);
```